**I heard Anthropic has a webinar about orchestrating Claude models. What is it actually about?**

The session is called "Building on the Claude Platform: Claude Fable 5 and model orchestration patterns," and Anthropic offers it on demand. Its purpose is to give developers a framework for thinking through two questions. One is how to use Claude Fable as an advisor, meaning the model that sets the strategy while a smaller, cheaper model does the work. The other is when to delegate work out to other models. The featured speakers are Brad Abrams, a Product Manager at Anthropic, and Jeremy Hadfield, who works in Applied AI at Anthropic.